**Q: My understanding is that the lesson plan skill still writes a science lesson even without the Learning Commons connector. True?**

That's correct, with a caveat attached to the plan. Anthropic's `k12-lesson-plan-creation` skill grounds science lessons in standards by following "Step 2 — Ground in standards" in its SKILL.md. If the Learning Commons Knowledge Graph is connected, Claude is told to use the Science section of `references/learning-commons-kg.md`. If it is not connected, Claude proceeds from best knowledge and adds a disclaimer footer. The Knowledge Graph connector, which provides academic standards across all 50 states and the progressions beneath them, is included for all teachers using Claude for Teachers.